A localization specialist has a helper in Claude Code that reformats whatever strings Claude hands it. The repository's long CLAUDE.md instruction files have nothing to do with that job, yet they load into the helper's context. The helper is a custom subagent, and on Claude Code v2.1.271 or later the `omitClaudeMd` frontmatter field solves this.

```yaml
---
name: string-formatter
description: Reformats the translation strings it is given
omitClaudeMd: true
---
```

The subagent then starts without the user, project, and local CLAUDE.md files. This suits subagents that take everything they need from the delegation prompt, the task message they receive. Managed policy files still load, except for managed subagents, which are the ones organization administrators deploy. The field is ignored when the agent runs as the main session agent through `--agent` or the `agent` setting.